Oskar inherited a plugin lookup script from a teammate at a retail group on Claude Enterprise. The script never named an organization in its requests. Oskar has now been handed a new key that has no organization of its own, and he plans to swap it in without changing anything else.

The script needs one edit first. On Get Plugin in the Claude API's Plugins API, the `organization_id` query parameter is listed as optional, but a key with no organization of its own must always pass it. The value is an organization's UUID or its `org_`-prefixed ID:

```bash
curl "https://api.anthropic.com/v1/organizations/plugins/$PLUGIN_ID?organization_id=$ORG_ID" \
    -H 'anthropic-version: 2026-10-21' \
    -H "Authorization: Bearer $ANTHROPIC_API_KEY"
```

Oskar adds the parameter to every Get Plugin call made with this key.